A bootcamp instructor is planning an afternoon session on voice apps. She has found example material with both a tutorial and a runnable program, and she wonders which one students should open first.

The ElevenLabs <> Claude cookbook in Anthropic's claude-cookbooks repository contains two pieces. The Low Latency Voice Assistant Notebook is an interactive, step-by-step tutorial that shows techniques for minimizing latency through streaming. The WebSocket Streaming Script is described by the cookbook as a production-ready conversational voice assistant with continuous microphone input, gapless audio playback and the lowest possible latency using WebSocket streaming.

The cookbook recommends a three-step sequence: set up the environment, work through the notebook, then run the script. The script comes last because it is meant to be tried after the concepts from the notebook are understood. Her session can follow that same order.